`max_list_cost` holds the spending cap inside the `budget` object of a CreateSession request in Claude Managed Agents (beta). Its `amount` is an integer string in cents, so `"2500"` is $25.00, and `USD` is the only currency. The budget is a hard cap on the session's list-priced spend. A session update can change or remove it later but can never add one.

```json
{
  "budget": {
    "type": "limit",
    "max_list_cost": { "amount": "2500", "currency": "USD" }
  }
}
```